**Q: If I have Claude set up an inbox rule, will it touch incoming mail that carries a blocked label?**

Yes, within limits. A rule that Claude creates applies to email that arrives later, and that includes email with a Microsoft Purview label your organization blocked through sensitivity label blocking (in beta for Claude Enterprise plans).

The rule can move or copy such an email, mark it as read, or set its category or importance. It can't forward, redirect, or delete email. Having a rule act on a message doesn't open it up to Claude, either: label blocking still applies when Claude tries to read the email.